**Q: Retrieving records is nice, but I'd love for Claude to run real computational tools, like predicting a structure or finding similar sequences. Can ToolUniverse do that kind of thing?**

It can. The ToolUniverse integration, a desktop extension in the Claude Desktop App, includes AI models and scientific workflow tools. AlphaFold handles protein structure prediction, and BLAST handles sequence similarity searching, which matches your two examples. For chemistry and drug work, ADMET-AI supplies drug property prediction models and ChemTools supplies chemical informatics utilities. Visualization tools for molecules and for data are included too. ToolUniverse acts solely as an integration platform for third-party services, so it bears no responsibility for their accuracy, completeness, or continued availability.